**Teams here are moving their classic claude.ai projects to the new projects experience. Anything to watch for with cost tagging?**

Watch the IDs. When a classic project (one that bundles chats) is upgraded, new work runs in the upgraded project, and that project carries an ID of its own. Classic project IDs start with `claude_proj_`, while projects in the new experience have IDs that start with `chan_`.

This matters for Claude Enterprise project tags because a project's tags count only for usage inside that project. A system that sets tags through the beta Admin API should therefore pick up the upgraded project's ID. Anyone who can open that project can copy it from the claude.ai URL, after `/project/` and before any question mark.